A presenter who wants to read notes, watch the time and see which slide comes next can get all of that in a second window while showing a Claude Slides deck. That window comes from the option called Present with speaker notes, and the deck needs to have notes first. For simply playing the slides full screen without leaving Claude, the option to use is Present.